Engineers who already know what they want to test on a slow Claude API application are not steered into a broader hunt. Their proposal defines the work, and their own metric, percentile and figures define how it is judged. Alternatives appear once and only after theirs, either because most of the wait sits outside what the proposal affects or because a paid proposal has no-extra-cost counterparts acting on the same term of task time. `/claude-api latency-optimize` follows this rule whenever the request names a specific change.